**Check results and test sessions in Checkly MCP: a comparison**

Checkly MCP, Checkly's official MCP (Model Context Protocol) server, offers tools that an agent can call. Its Claude marketplace listing says that it allows inspection of checks, test sessions and result assets, along with Rocky root cause analysis, status pages, incidents and account context. The first three items map onto two families of tools whose names run largely in parallel, one for checks and one for test sessions.

| Purpose shown by the name | Checks | Test sessions |
|---|---|---|
| List results | `list-check-results` | `list-test-session-results` |
| Get one result | `get-check-result` | `get-test-session-result` |
| List result assets | `list-check-result-assets` | `list-test-session-result-assets` |
| Fetch one result asset | `fetch-check-result-asset` | `fetch-test-session-result-asset` |
| Get the session itself | no matching name listed | `get-test-session` |
| Statistics | `list-check-stats` | no matching name listed |
| Performance summary | `get-check-performance-summary` | no matching name listed |

Four rows match exactly, with "test-session" standing where "check" stands. Result assets follow the same pattern in both families: a plural `list-` tool and a singular `fetch-` tool. These two asset tools are the only ones in the listing whose names start with `fetch-`.

The families differ in their extras. Checks have two more tools, for statistics and for a performance summary, which brings that group to six. Test sessions have one more, `get-test-session`, for a total of five.